A Windows technician is troubleshooting a trader's PC and is about to clear the Office add-in cache. The trader has months of conversations with Claude in Office on that machine.

He should export first. The README of the claude-for-msft-365-install plugin, in Anthropic's anthropics/financial-services repository, advises exporting a user's Claude Office add-in data before a machine is rebuilt, or, on Windows especially, before anyone clears the Office add-in cache. The reason is that `Wef` holds the add-in's storage as well as the manifest cache. Anthropic does not back up this data and cannot restore it into the add-in. The Windows export is one line:

```powershell
.\scripts\export-addin-data.ps1 -Out "$env:USERPROFILE\claude-export"
```

The resulting folder contains sign-in credentials and connector tokens as well as conversation text, so he treats it as a secret.